**AWS GovCloud (US) with the Claude apps gateway**

AWS GovCloud (US) works as an Amazon Bedrock upstream for the Claude apps gateway after changes to the region, model IDs, and IAM permissions. Set the upstream's `region` to `us-gov-west-1` or `us-gov-east-1`. Use `us-gov.` inference profiles instead of the `us.` profiles in the built-in catalog; the command below lists those your account has. In IAM permissions, write `arn:aws-us-gov:` for `arn:aws:` and `us-gov.anthropic.*` for `us.anthropic.*`. If the gateway also has upstreams outside GovCloud, a developer's whole conversation can go to one without notice unless `groups` lists prevent it.

```bash
aws bedrock list-inference-profiles --region <region>
```